**My IDE isn't suggesting imports for the Anthropic Java classes, and we build with Maven. What are the packages, and how do I launch the program?**

Two packages cover the Claude API quickstart for the Anthropic Java SDK. The client class `AnthropicOkHttpClient` is in `com.anthropic.client.okhttp`, and the types `Message`, `MessageCreateParams` and `Model` are all in `com.anthropic.models.messages`:

```java
import com.anthropic.client.okhttp.AnthropicOkHttpClient;
import com.anthropic.models.messages.Message;
import com.anthropic.models.messages.MessageCreateParams;
import com.anthropic.models.messages.Model;
```

With Maven, the command has the main class in it, which is `QuickStart` for the file `QuickStart.java`:

```bash
mvn compile exec:java -Dexec.mainClass=QuickStart
```

A Gradle project uses the shorter `gradle run`, and its `build.gradle.kts` sets `mainClass = "QuickStart"`. Either build tool needs JDK 25 or later for this quickstart.